**Why doesn't NRI just rely on public LLM benchmarks when choosing a model for clients?**

According to the description of its Code w/ Claude 2026 session, NRI looks past standard LLM benchmarks and runs its own model evaluations from a business perspective. These evaluations are continuous, and they span different industries and business types. The stated purpose is to give clients the right model for each release. The session's title, "How NRI picks models with business-task benchmarks: A continuous eval loop for enterprise adoption," reflects the same idea: models are judged on business tasks, and the evaluation ("eval") runs as an ongoing loop.